**`Client::MODEL_NONSTREAMING_TOKENS` and `Resources::Messages::MODELS_TO_WARN_WITH_THINKING_ENABLED`**

These two constants in the Anthropic Ruby SDK are exact-match tables mirrored from the other SDKs. The repository's CLAUDE.md names them as the accepted precedents for code that keys behavior on a model ID. Beyond them, it warns contributors against inferring capabilities from model IDs, because lists of model names go stale at the next launch and rarely cover the Bedrock and Vertex spellings. The recommended alternatives are an explicit option or simply sending the request.